The digest skill in Anthropic's Enterprise Search plugin tells Claude to organize a digest by topic, project or theme, not by the tool an item came from, and to merge related activity across tools. Its example places email, chat and cloud storage items under one heading (`~~` marks a placeholder for a tool category):

```
## Budget Planning
- ~~email: Finance team requesting Q2 projections by Friday
- ~~chat: Todd shared template in #finance (Monday)
- ~~cloud storage: "Q2 Budget Template" shared with you (Monday)
```